**Q: Once a piece I made with AI help is done, what should I measure it against?**

Measure it against your own standards. Claude Academy's AI Fluency for Creative Work course lists this among the key takeaways of its Delegation and Diligence lesson: when you have delegated to AI, check the finished work against the standards you hold. If you are a designer who handed part of a project to an AI tool, that means reviewing the completed piece by your own bar. The advice sits alongside the lesson's three Diligence checks, Creation, Transparency and Deployment, which are there to help you delegate responsibly.